The early reachability audit, stage 2 of the attack-surface-analysis skill in the Claude Security plugin for Claude Code, distinguishes processing from rejection when it compares implemented message ordering against required ordering. A message rejected at dispatch, before its body is touched, is correctly gated. The finding is handler or parser code actually executing early, that is, in a state before the one where the protocol permits the message to be processed.